Thinking about what a tool just returned, before making another call and without waiting for a new `user` message, is possible on the Claude API. Requests with adaptive thinking have this ability with no extra step. For manual extended thinking, a developer has to check the chosen model, because support is model-dependent. The feature that places thinking between tool calls in this way is called interleaved thinking.